A brewery owner worries that the sales total in his final report will differ from the one he approved while going through the books. The close-month skill in Anthropic's small-business plugin rules this out by giving one step authority over the figures. Step 1, run by the month-end-prep skill, reconciles the ledger, and the skill says of it: "This step owns the numbers." Nothing later in the chain recategorizes a transaction or restates revenue. The cash forecast in Step 2 (cash-flow-snapshot) and the published packet in Step 3 (report-builder) only cite the closed books. Among the skill's prohibitions for Claude is "Do not restate a number downstream." Under that rule, the revenue the brewer signed off on at the close is the revenue that the forecast and the report are meant to use.